Sofia handles software for a property brokerage and is writing a short internal note on a connector her colleagues want to add to Claude. She wants to separate the tools that deal with files and the account in general from those tied to one kind of deal document.

In CREparser Deal Review, the names make that split visible. The general document and account tools on its Claude marketplace listing all begin with the prefix `cre_`:

```
cre_account
cre_combine_pdfs
cre_delete
cre_open_upload
cre_prepare_upload
cre_read_document
cre_read_pages
cre_search_text
```

The other listed tools start with the subject they concern, such as `lease_`, `loan_`, `rentroll_` or `t12_`. Sofia can put these eight `cre_` tools in the general group and sort the rest by their own prefixes.